**Need the exact tool JSON for an uncached web fetch. Messages API.**

Put this in the request body:

```json
{
  "tools": [
    {
      "type": "web_fetch_20260309",
      "name": "web_fetch",
      "use_cache": false
    }
  ]
}
```

The `type` matters. `web_fetch_20260309` is the earliest version of Claude's web fetch tool that supports `use_cache`, and `web_fetch_20260318` supports it too, while `web_fetch_20250910` and `web_fetch_20260209` do not. Leave the field out and it defaults to `true`, which permits cached content. Bypassing the cache increases latency, so send this definition only when a user explicitly wants fresh content or the page changes rapidly. Microsoft Foundry deployments hosted on Azure can't use it, because they support only `web_fetch_20250910`.